When you don't have an install link at hand, a search works as another route to adding Claude's chat panel to VS Code or Cursor. Go to the Extensions view in your editor and type the product's name. The search term is "Claude Code", and it is how you look up the Claude Code extension for installation.